`application/x-www-form-urlencoded` is one of two body formats accepted by the pushed authorization request (PAR), token and revocation endpoints of Claude Platform OAuth (beta). JSON is the other. Whichever one a request uses, its `Content-Type` header has to describe that format. This form-encoded token refresh is from a confidential client that authenticates with a client secret:

```bash
curl https://auth.claude.com/v1/oauth/token \
  -H "Content-Type: application/x-www-form-urlencoded" \
  --data-urlencode "grant_type=refresh_token" \
  --data-urlencode "refresh_token=$REFRESH_TOKEN" \
  --data-urlencode "client_id=$CLIENT_ID" \
  --data-urlencode "client_secret=$CLIENT_SECRET"
```